# How to get started with the Claude for Nonprofits plugin

The Claude for Nonprofits plugin is Anthropic's set of skills and connectors for nonprofit teams, released October 26, 2026. These steps cover setup.

1. **Check your plan.** Nonprofits on Claude Team and Enterprise plans receive the plugin automatically and at no additional cost.

2. **Review admin controls.** According to Anthropic, admins manage who has access and which connectors the organization can use, and Anthropic doesn't train its models on the organization's data by default. IT teams can find security and compliance documentation in the Anthropic Trust Center.

3. **Map your organization first.** Anthropic recommends beginning here because the other skills build on the map. Ask Claude to map where your organization keeps its information. The mapping skill asks where each kind of record lives, such as donor data, grant files, finances, and policies. With memory on, the map is saved for each person. Claude then offers to connect tools it can't reach yet. Since every other skill reads the map first, you avoid pointing Claude to the same place for each task.

4. **Put an AI policy in place.** If you have none, the Claude Academy tutorial "Claude for Nonprofits: Data handling and your AI use policy" walks admins through how Claude handles their data and how to draft and roll out a simple AI use policy.

5. **Show staff the policy check.** Staff can ask "Can I use Claude for this?" and get an answer based on your organization's own AI policy.